**For a Claude Enterprise job that reads the IP allowlist and then updates it, I need both `read:ip_allowlist` and `write:ip_allowlist`, right?**

One scope is enough. On an Enterprise Admin API key, `write:ip_allowlist` permits reading the list as well as replacing it, so it covers both halves of your job. It's also the only scope of the three that allows a replacement in this beta Admin API feature (header `anthropic-beta: admin-ip-allowlist-2026-10-22`):

| Scope | Read the list | Replace the list | Also allows |
| --- | --- | --- | --- |
| `write:ip_allowlist` | Yes | Yes | |
| `read:ip_allowlist` | Yes | No | |
| `read:org_audit` | Yes | No | Reading other organization data |

For a tool that only looks at the ranges, `read:ip_allowlist` is the one to grant.